**Q: When my product photo is already attached in a QuickDesign job, how much should the prompt say about what the product looks like?**

Leave the product's appearance to the photo. The QuickDesign skill, which covers nano-banana-2 image edits and Seedance 2.0 R2V videos, counts it as a common mistake to describe the product in prose and also pass it as `@Image2`, the second reference image. It says to pick one, because verbose prose dilutes the reference signal. The recommended split is that the reference carries the product and the prose covers action and setting. A prompt would say that the held shoe matches `@Image2` exactly, then spend its remaining words on what the person does and where the scene takes place.